**Deciding whether an agent gets internet lookups**

A consultancy is building two agents: a general office assistant that takes whatever staff ask, and a monitor whose stated job is reading competitors' public pricing pages. The developer is tempted to give both of them web access just in case.

In Managed Agents on Claude Platform, the agent toolset's `web_fetch` and `web_search` tools should be enabled only when the job as described needs the web. A general-purpose or open-ended job keeps them off. The office assistant's tools entry for `client.beta.agents.create` (Python SDK, beta namespace) is therefore:

```python
{
    "type": "agent_toolset_20260401",
    "default_config": {"enabled": True, "permission_policy": {"type": "auto"}},
    "configs": [
        {"name": "web_fetch", "enabled": False},
        {"name": "web_search", "enabled": False},
    ],
}
```

The pricing monitor plainly depends on the web, so its definition sets `"enabled": True` on the web tools that it requires.